**Q: In evaluator-optimizer, if the check fails, does the whole thing just end with a rejection?**

No, a rejection starts another round. The evaluator-optimizer is a workflow pattern for Claude applications in which a Producer creates output from input and a Grader evaluates that output against criteria.

When the Grader rejects a submission, its feedback goes back to the Producer, which uses it to improve the output. The Producer then submits again and the Grader evaluates again. This exchange of submissions and feedback is the pattern's feedback loop, and it continues until the Grader accepts the output. Acceptance by the Grader is what ends the cycle.